The Assignments tab of an Intune app-protection policy decides which employees the policy covers. For Claude for Intune, the managed Claude app for iOS and iPadOS on Enterprise plans, the assignment must go to a user group containing everyone who will use the app. Device groups aren't an option, since app-protection policies can only target user groups. Admins should also review excluded groups so that none of them removes a person who will use Claude for Intune, which signs out employees whom no policy covers.